**Q: I heard there's a "fallback credit" on the Claude API. With server-side fallback, what code do I write to claim it, and why does it sometimes seem to be missing?**

There's nothing to write. Under server-side fallback, the beta feature that retries a refused request on another model, the API applies fallback credit for you.

To spot it, open `usage.iterations` and find the fallback attempt's entry. The credit shows there as cache reads in place of cache writes: tokens appear under `cache_read_input_tokens` where you'd otherwise see them under `cache_creation_input_tokens`.

Its absence has two ordinary explanations. The credit can be zero. Also, a turn served by sticky routing, which skips the first model on later turns, gets no fallback credit.